The competitive-brief skill in Anthropic's Marketing plugin includes four further kinds of third-party secondary sources beyond review sites, analyst reports and news. Social listening gives mentions, sentiment and share of voice. SEO tools give keyword rankings, organic traffic estimates and content gaps. Financial filings, for public companies, show revenue, growth rate and investment areas. Community forums such as Reddit and Discourse, and industry chat groups such as Slack communities, show user sentiment.